Step 12 of the `onboarding` skill in Anthropic's Claude for Manufacturing plugin is called Connector options. It runs once, after the gaps list (the skill's list of anything still missing) has been produced. The step covers every system the plant named in Step 1 except the four supported connectors, which are Microsoft 365, Oracle NetSuite, Infor M3 and Autodesk Fusion. For each remaining system it reports what exists, so that the plant can choose. The step never connects anything itself.